Logging a readable reason for a failure is part of any Python loop that follows an agent session. Claude Managed Agents (beta) puts session errors on the same event stream as the agent's messages, so the loop needs a branch for them. The branch below tests `event.error` before reading its `message` and substitutes `"unknown"` when nothing is there. The event type to match is `session.error`.

```python
with client.beta.sessions.events.stream(session.id) as stream:
    for event in stream:
        if event.type == "session.error":
            print(event.error.message if event.error else "unknown")
            break
```